**Decision guide: choosing `geometry_path` on the claude-for-manufacturing intake form**

Every line item on the intake form of the claude-for-manufacturing plugin (anthropics/claude-plugins-official) has a required `geometry_path` of `C2`, `C1`, `B`, `A` or `none`. The value decides what the `rfq-to-quote` skill can do at its design step. It is chosen line by line from what the customer's RFQ (request for quotation) package actually holds. Classifying is an act of reading and builds nothing, and a line is never relabelled to a path it is not.

1. **The package has a drawing and names a different prior part's CAD model as the starting point.** Choose `B`. A request such as "like PN-4402-A but 10 mm longer" fits. The prior model is opened, the changes are applied, and the result is saved as a new document, leaving the prior model untouched. If that model is not available, `rfq-to-quote` runs the line as `C2` and says so.
2. **The package has a drawing and names no such model.** Choose `C2`, the normal case. The drawing can be a PDF, an image or a text extract of one, and the part is built from it.
3. **The package has a STEP or other 3D file but no drawing.** Choose `C1`. The file is imported and read, and nothing is generated. STEP import is unverified.
4. **The package has written specifications only.** Choose `A`. The part is built from the text with every dimension marked `from_text`, and any price is a ROM (rough order of magnitude), never a firm quote.
5. **The package has no geometry at all.** Choose `none`. A repeat part named only by its number is the typical case. The design step does not apply, and the line is priced from its routing after Gate 3 or becomes a question to the customer.